**Preventing duplicate SIEM records from the Claude for Government Compliance API**

Retrying a page can deliver an event twice, and so can an overlapping `since` value, which is normal when the watermark is set one hour before the newest event seen. Neither has to produce duplicate records in a SIEM that ingests Claude for Government audit events. The collector just needs to recognize events it already forwarded, and the Compliance API supplies a value that never changes for an event and is never shared with another. That value is the event's `id`.